**Q: Trying to run one Claude Managed Agents session without the agent's MCP servers. Setting `mcp_servers` to `[]` fails with a 400. Why can't I just remove them?**

The session's tools probably still point at one. With `agent_with_overrides`, which changes an agent's configuration for a single session, clearing `mcp_servers` returns a 400 error if the effective `tools` list contains an `mcp_toolset` entry referencing one of the agent's servers. When you omit `tools`, those entries are inherited from the agent.

Fix it in the same request: override `tools` with a list that drops the `mcp_toolset` entries, and clear `mcp_servers` alongside it. A `tools` override replaces the agent's list completely, so include every other tool the session should keep.